**A security sweep flags an outdated permission**

During a quarterly tidy-up, a contractor for a fitness-coaching chatbot lists settings marked as outdated and proposes deleting them all, reasoning that anything missed can be restored next week. One entry in the Claude Console doesn't allow that.

The entry is `org:billing_attribution`, the deprecated scope of Linked billing, the beta Claude Platform OAuth feature through which customers pay for Claude usage from their own Claude organization. OAuth apps created before `billing:attribution` existed can still have it. Once it's removed on the app's **Permissions** tab, the app can never add it back.

Gyms that approved only this scope hold no token of their own and are billed as the operator service account, the identity of the chatbot's back end. To give them tokens, turn on `billing:attribution` and **Offline access**, confirm a default workspace, and have each gym approve again with `billing:attribution offline_access`.